The runbook for an event-ticketing company's Claude assistant, sold to venues through Amazon Bedrock, keeps failing review. Its steps mention workspaces and storage settings that don't match what the AWS engineers work with.

The author copied from Anthropic's linked pages on Enterprise Frontier Safeguards (EFS), the feature that keeps retained prompts and responses in customer-controlled storage. The pages that the Amazon Bedrock platform guide links to describe Claude Platform, so a Bedrock platform reads them with these substitutions:

- **Workspaces:** a workspace with EFS on becomes the end customer's Bedrock project, and a workspace without EFS becomes sending requests without a project.
- **Storage setup:** it is done through AWS.
- **Getting Safety Cases**, the reports of possible misuse found by automated review: they arrive only as files.
- **Alerts for new Safety Cases:** use S3 event notifications.

Each runbook step touching one of these four topics needs its Bedrock version.